The frontend-design skill in Anthropic's claude-plugins-official repository tells Claude to write interface copy from the end user's perspective. Things should be named in simple language, by what users will understand, and not by how the system is built. The skill's own example contrasts a user-facing word with an implementation term: "A user manages notifications, not webhook config."